**New cloud sessions and reclaimed VMs start without a mod's saved data**

Reopening a Claude Code cloud session does not guarantee that a mod finds its earlier data. If the session's VM was reclaimed in the meantime, the session resumes on a fresh VM that lacks what it had written. A brand-new cloud session is in a similar position: settings or history saved by previous sessions, local or cloud, do not carry into it. Both gaps affect `$.store`, the mod's key-value store, because Anthropic-hosted cloud environments keep it on the session's VM. Mods cover them by supplying a fallback whenever `$.store.get` resolves to `undefined`.